**Q: I'm pretty new to Claude Code. I had auto mode on and everything was rolling along, then out of nowhere it started asking my permission again. Did I switch something off by accident?**

Most likely auto mode paused itself. In auto mode, a classifier model reviews Claude's actions instead of you, and Claude Code counts how often that classifier says no. Once it blocks an action 3 times in a row or 20 times total, auto mode pauses and Claude Code goes back to prompting you.

You don't need to re-enable anything. Approving the action in the prompt resumes auto mode. If this keeps happening, the classifier is usually missing context about your infrastructure, and you can report false positives with `/feedback`.